Several sessions that must all start from the same revision of a repository can be pinned to one commit SHA in Claude Managed Agents (beta). A session can equally be pointed at a branch by name, using `{"type": "branch", "name": "main"}`. Either choice overrides the default branch and goes in the `checkout` field of the `github_repository` resource, spelled `Checkout` in C# and Go. In Python, with the commit form:

```python
{
    "type": "github_repository",
    "url": "https://github.com/org/repo",
    "checkout": {"type": "commit", "sha": "..."},
}
```